**Besides the skills, the Apify plugin lists an agent simply called "apify". What is its role?**

The `apify` agent acts as a router. It is the Apify plugin's agent for web scraping, automation and Actor development, Actors being Apify's serverless cloud programs. According to the plugin's listing in the Claude marketplace, it routes user requests to the appropriate skill or MCP tool based on intent, meaning what the user is trying to accomplish. The plugin has five skills, covering Actor development, project conversion, output schema generation, SDK integration and scraping, and `apify` is the only agent it includes.